Before depending on one of Anthropic's example skills for a critical task, a developer should always test it thoroughly in their own environment. Anthropic's stated reason is that the examples exist only for demonstration and education. Claude may offer some of the same capabilities, yet its actual implementations and behaviors may not match what the published skill shows. This warning appears under the Disclaimer heading in the README of the GitHub repository anthropics/skills.